The **Effort** control in the model picker of Claude Desktop on third-party (3P) is where users choose an effort level. An effort level sets how much thinking Claude puts into each response. Raising it involves a trade: higher levels give more thorough answers, but those answers take longer and use more tokens.